Priya's mobile team can sign in from Claude Code, yet every model request to Amazon Bedrock comes back as a 502. The container runs on an EC2 instance, and its log repeats `Could not load credentials from any providers`.

For a Claude apps gateway on EC2, the cause is IMDSv2, the instance metadata service. Its default hop limit of 1 blocks the instance-metadata request made from inside the container. Raising the limit to 2 fixes it:

```
aws ec2 modify-instance-metadata-options --instance-id <id> --http-put-response-hop-limit 2
```

Priya can also set the limit in the launch template. One caution applies either way: the change affects every container on the instance. She should prefer ECS task roles where they are available, or apply the change on an instance dedicated to the gateway.